**We launch our self-hosted Managed Agents server tomorrow. Should I just start it and create a credential to see whether the secret manager works?**

There is a check built for this, and it belongs before that first start. When a self-hosted Claude Managed Agents server has a `secret_store` section, which sends vault credential secrets to your secret manager, run `cma-server validate-store`. The command doesn't start the server. It creates a test secret under the name prefix from your settings, reads that secret, and then deletes it. On a host, the command is:

```bash
./cma-server validate-store -config /etc/cma-server/config.yaml
```

Run it where the server runs, with the server's environment. It isn't only a launch-day step: repeat it after any change to the access policy.